"Invite only" is the default option in the User provisioning section of the Organization and access settings, where an organization decides how users are added once single sign-on (SSO) is enabled. It applies to Claude Team plans, Enterprise plans and Claude Console organizations that use SSO. Under Invite only, users are added and removed directly in the Claude or Console settings. Just-in-Time (JIT) provisioning is an automated alternative.